Marisol, a product designer, already has a flat blue picture behind her conversations in the Claude Code Desktop app, and she wants a soft light that trails her cursor across it. A Claude Code mod (a plugin whose JavaScript hooks draw in the interface) can do this in the app's Code tab with the `Shader` element. She wraps one `Svg` child in a `Shader`, and the element names a shader file, which is code that computes each pixel's color on the GPU. The app draws the shader's result over the `Svg`, so her picture stays underneath.

```javascript
Shader({
  module: './glow.ts',
  values: { warm },
  children: [Svg({ source: STILL, alt: 'A dark blue background' })],
})
```

Here `STILL` is her SVG markup and `warm` is a number passed to the shader. `Shader` requires Claude Code v2.1.326 or later in the Code tab, and the terminal doesn't draw backdrops.